`qss.md`, the Zoom QSS API reference in the rest-api skill of the partner-built Zoom plugin for Claude, states that it is meant for endpoint discovery and inventory. It distinguishes itself from the skill's `examples/` directory, which it links as `../examples/`. That directory is for orchestration patterns, and the reference says it should not be used as the canonical source of path names.